Creating an item only when a search finds no existing one takes more than a single Model Context Protocol (MCP) call. A Claude Code plugin can chain the calls: search first, create on a miss, attach metadata, then hand back the final item ID. In the mcp-integration tool-usage reference of the plugin-dev toolkit, this chaining is named the sequential tools pattern.

```markdown
Steps:
1. Search for existing items: mcp__plugin_api_server__search
2. If not found, create new: mcp__plugin_api_server__create
3. Add metadata: mcp__plugin_api_server__update_metadata
4. Return final item ID
```